Following Anthropic's example of federating an Okta service app to the Claude API through Workload Identity Federation can call for disabling one requirement on the Okta application. That possibility does not relax anything for production, where the configuration must satisfy the organization's own security requirements. The requirement in question, found on the service application, is Demonstrating Proof of Possession (DPoP).